**Q: How tight can I make the attribute condition on my Google Cloud provider for Claude Tag? One channel only, or is it all-or-nothing?**

You have three options. For one agent (Claude's identity in one Slack channel), compare the full subject:

```text
assertion.sub == "<full subject>"
```

For several agents, join one such comparison per agent with CEL's or operator. To admit every agent in your organization, use the prefix form:

```text
assertion.sub.startsWith("wimse://identity.anthropic.com/org/<your organization ID>/agent/")
```

Listing exact subjects is the strongest form, though it refuses each new agent until you add its subject. The prefix form is the minimum. It lets every agent in your organization into the workload identity pool, but you can still grant IAM roles only to individual agents' `principal://` members.